**Decision guide: does Server4Agent match the job?**

Three questions help show whether Server4Agent, a plugin in the Claude marketplace for publishing AI-built apps, is described as covering a given project. The answers below rest on the claims in the plugin's own listing.

*Is the project one of the named types?* The plugin's hosting component, written in lowercase as server4agent, is described as building and hosting six kinds of things: web pages, sites, apps, APIs, bots and scheduled jobs. A single page, a bot or a job that runs on a schedule would each fall within that list.

*Does it need its own address?* The Server4Agent listing says that web pages, sites, APIs, bots and scheduled jobs go live at their own URL. The server4agent component's description calls this a live URL.

*Does it need to outlast the chat?* The listing says that published work sits on a server that keeps it running. The server4agent component's description goes further and calls the server persistent, one that keeps projects running after the conversation ends. Take a person who asks Claude for a scheduled job: by this description, the job would go on running once that conversation is over.

A project that meets all three conditions fits what Server4Agent says it does. The plugin includes two components. One is the lowercase server4agent component already discussed, which handles building and hosting. The other is a connector, a link to an outside service, named Server4agent with a capital S, and the address that it connects to is mcp.server4agent.com.